**Claude Code: mod with `tool.check` vs. PreToolUse hooks. Which goes first?**

The hooks go first. `PreToolUse` hooks are custom shell commands that Claude Code runs before the permission prompt to evaluate a tool call. Once they have run, a mod you installed that handles the `tool.check` event gives its answer on the call.

What that later answer can change depends on your setup. Claude Code's built-in guard loads by default with managed settings, a `managed-mcp.json` file, or a Team or Enterprise `/login` as the session's credential. In that case, by default, a call that a `PreToolUse` hook blocked stays blocked when a mod that isn't your organization's approves it. With none of those three in place, the mod can approve a call the hook blocked.